**Subjective tests and the division of labor in `/privilege-log-review`**

A privilege log lists the litigation documents for which privilege is claimed, and each entry carries a privilege designation. The privilege-log-review skill, invoked as `/privilege-log-review`, belongs to the litigation-legal plugin in Anthropic's claude-for-legal GitHub repository. It directs Claude to perform a first-pass review of such a log, sorting out the obvious entries so that the attorney's time goes to the ones that need thought.

Close calls fall outside the job. The skill tells Claude not to make them and supplies a flag instead, ⚠️, whose meaning it gives as "a human decides."

What counts as a close call is tied to subjective tests, and the skill names four:

- **Dominant purpose**, which arises when in-house counsel does both legal and business work and a communication might be either kind of advice.
- **Reasonable contemplation**, the fact-specific question of whether pre-litigation work product was made in "reasonable contemplation of litigation."
- **Common-interest scope**, which bears on whether a third party on a communication is within the privilege.
- **Waiver by later sharing**, which comes up when the history of sharing a document afterward is ambiguous.

Whenever a call turns on a subjective test, the instruction is the same: keep the privilege designation on and flag the entry. The skill explains the asymmetry by saying that under-designation waives privilege, while over-designation is correctable.

The same restraint applies to the documents themselves. By its own description, the skill neither produces nor withholds them. It splits the roles in three steps: the skill advises, the attorney decides, and the attorney acts.